A platform engineer wants requests from his laptop to wait longer and go to a different host. He adds `API_TIMEOUT_MS` and `ANTHROPIC_BASE_URL` to the `env` key of `~/.claude/settings.json`, opens a session on his own computer in Claude Desktop's Code tab, and sees no difference.

Claude Desktop sets some environment variables itself, and these two are among them, which is why setting them changes nothing in local sessions. In a local session, Claude Code also ignores a value for either variable that comes from a settings file.

Each goal has its own route. For a timeout longer than Desktop's `900000` (15 minutes), install the Claude Code CLI, set `API_TIMEOUT_MS` in your shell, and run `claude` in your terminal. To use a gateway, set up Desktop's third-party inference configuration instead of setting `ANTHROPIC_BASE_URL`.